A nightly cleanup report at an engineering consultancy flags teams in its Claude Enterprise organization that grant no permissions. One morning it flags a team that plainly has several. The developer finds that her code treats a missing value and an empty list as the same thing.

The Admin API gives them different meanings. A group's `role_ids` field lists the IDs of its attached custom roles. An empty list, `[]`, describes a group with no roles. A `null` means role data was temporarily unavailable, so the read was degraded and says nothing about what the group really has.

The fix is to test for `null` explicitly before testing for emptiness. On `null`, the report retries the read, for example with `GET /v1/organizations/rbac_groups/{rbac_group_id}`, using an Enterprise Admin API key with `read:rbac_groups`. Only a group whose `role_ids` comes back as `[]` goes on the cleanup list.